Python code that reads Claude's answer from the first content block can land on the wrong thing, because current models may place a thinking block ahead of the text in a Claude API response. Indexing `response.content[0]` is therefore unreliable. Filtering by block type and joining the text avoids the problem, which is what the `get_text` helper in the Claude Cookbook guide "Summarization with Claude" does; the full helper also raises an error when no text block exists. Its core lines are:

```python
text_blocks = [block.text for block in response.content if block.type == "text"]
return "".join(text_blocks)
```